**Q: My script gets 429s from the Claude Enterprise Admin API, yet no single endpoint sees more than 60 calls a minute. Why?**

The limit isn't counted per endpoint. All eight spend limit and spend limit increase request endpoints of the Claude Enterprise Admin API share a single limit of 60 requests per minute for the whole organization, and requests over it return 429 Too Many Requests.

For example, 40 calls to `GET /v1/organizations/spend_limits/effective` plus 30 calls to `GET /v1/organizations/spend_limit_increase_requests` in one minute add up to 70, which exceeds the limit. Keep your organization's combined traffic to these endpoints within 60 per minute. The API is in public beta for organizations on Enterprise plans with usage credits enabled.